**Claude replied with questions before touching the files**

Lucía, a security analyst, sent her audit-prep request and expected renamed files. What she got first was a handful of questions about what the audit covers, and she wondered whether her prompt had failed.

This is expected in a Claude Cowork task in the Claude desktop app. After the initial prompt, Claude may ask questions about the audit scope and requirements. It may then list its steps and mark each one done as it works, which lets Lucía follow the progress.

The questions are worth answering, because the answers help Claude work more independently and produce results closer to finished. If Claude asks about scope, Lucía can reply that her SOC 2 audit covers security, availability and confidentiality, and that the audit period runs from January through December 2024.